A shell script that calls the Claude API with `curl` doesn't need the `ant` CLI's access token copied into it by hand. The token can be fetched inline, at the moment the request is built, with this header option:

```bash
-H "Authorization: Bearer $(ant auth print-credentials --access-token)"
```

The `$(...)` form is command substitution, and the command whose output follows `Bearer` is `ant auth print-credentials --access-token`.